**Holder of the EFS bucket and key on Amazon Bedrock**

The holder is whichever party keeps an end customer's S3 bucket and KMS key under Enterprise Frontier Safeguards (EFS): either the platform, meaning the company that serves Claude through Amazon Bedrock, or the end customer itself. That party creates both resources by following AWS's bucket and key instructions. They belong in the Region where the end customer's Bedrock project will be created. In the bucket policy and in the key policy, `aws:SourceAccount` takes the platform's AWS account ID, and the end customer's account ID is the wrong value there.